A recruiting platform's hourly job copies Claude activity records into a log store, asking each time only for the previous hour. A later manual check finds a record of an Anthropic staff view that the job never collected.

The cause is late indexing. The Compliance API Activity Feed usually has a 1-minute indexing lag, but Access Transparency's `anthropic_access` (human view) and `cmek_preserve` (content preservation) events do not follow it. One can become visible up to 2 business days after its `created_at`, the time Anthropic recorded it, long after the job has passed that hour.

When polling by `created_at` window with `created_at.gte` and `created_at.lt`, the developer should overlap consecutive windows by at least 2 business days for these two event types. Overlap returns repeats, and each activity's unique `id` lets the job discard them.